**Q: Claude found my list item as `ref_7`. Can it drag that reference onto another element to reorder the list?**

Not by reference. In the browser use tool (`browser_toolset_20260801`), the drag-related members take a `CoordinateTarget`, a coordinate in the viewport, and none of them takes an element reference:

- `left_click_drag` presses at `from`, drags to `target`, and releases. Both inputs are coordinates.
- `left_mouse_down` presses and holds the left button at a coordinate, and `left_mouse_up` releases it at one. Together they make a custom drag.
- `mouse_move` moves the pointer to a coordinate.

Reordering your list therefore needs the positions of the item and of the drop point. Because the API doesn't check input bounds, have your application validate those coordinates against the viewport before it acts.